# Design note: how the on-off switches in Claude Tag fit together

Claude Tag (Claude in Slack) organizes its "where does it work" settings by scope. Three kinds exist: channel, workspace, and whole organization. Under **Claude's access > Channels**, every scope gets a page, with the **Slack** page standing for the organization.

**Local switches.** At the top of a workspace's or channel's **General** tab sits **Enable Claude Tag in this workspace** or **Enable Claude Tag in this channel**. Only an Owner or a Claude Tag admin can flip it. With it off, inviting Claude back doesn't make it respond in that scope. An @-mention draws a disabled notice in place of a reply, except in a Slack Connect channel, where no notice is posted.

**The organization switch.** **Respond in all channels**, on the **Slack** page's **General** tab, stops Claude in every channel when turned off, but leaves running any workspace or channel whose own switch is on. That exception supports a one-channel pilot: turn the organization switch off and the chosen channel's switch on.

**The single-switch variant.** An organization whose tab reads **Respond in channels** has one on-or-off switch rather than per-scope switches and version settings. Turning it off stops Claude in all channels of all connected workspaces.

**Data.** Turning off a switch deletes nothing, and neither does asking Claude to stay quiet or removing it from a channel. A channel's memory and routines stay on record after removal and come back when Claude is re-added. One caveat holds for organizations with a retention period for sessions: a channel's sessions can still be deleted once their inactivity outlasts that period.